Item-based initialization, where an item is handed to the service's `init`, is the approach that current Zoom Contact Center references emphasize. A developer reading other documentation may still run into a shorter form that passes only a string, `service.init("EntryId")`. This mismatch is one of the contradictions and drift signals recorded in the Samples Validation Summary, part of the contact-center skill of the partner-built Zoom plugin for Claude in anthropics/knowledge-work-plugins.